# "It didn't fix anything": a pairing conversation about Claude's text editor tool

Two engineers look at a script written with the Anthropic Python SDK.

```python
client = anthropic.Anthropic()

response = client.messages.create(
    model="claude-opus-5-6",
    max_tokens=1024,
    tools=[{"type": "text_editor_20250728", "name": "str_replace_based_edit_tool"}],
    messages=[
        {
            "role": "user",
            "content": "There's a syntax error in my primes.py file. Can you help me fix it?",
        }
    ],
)
```

**Mira:** I ran this and `primes.py` is unchanged. Is my `tools` entry wrong?

**Tomas:** No. That `type` and `name` are how a Messages API request enables the text editor tool. What does `stop_reason` say?

**Mira:** `"tool_use"`. The `content` has a sentence of text, then a `tool_use` block with an `id`, a `name`, and `"input": {"command": "view", "path": "primes.py"}`.

**Tomas:** Then `claude-opus-5-6` is asking to see the file before touching it. The tool runs in your environment, so your code has to open `primes.py`.

**Mira:** How do I hand the contents back?

**Tomas:** In a second request. Add a `user` message containing a `tool_result` block, put the file text in its `content`, and copy the `id` of the `tool_use` block into `tool_use_id`.

**Mira:** Only that message?

**Tomas:** Send the `tools` definition again, and in `messages` put your original prompt first, Claude's assistant turn second, and the result third.

**Mira:** And after that?

**Tomas:** In this scenario `claude-opus-5-6` finds the error in what you returned and calls `str_replace`, the command that swaps one string for another. It asks to turn `for num in range(2, limit + 1)` into `for num in range(2, limit + 1):`. Your code makes that edit and returns the result as well.